**Q: My understanding is that Claude Code subagents can't launch subagents of their own by default. Still accurate?**

That matches Claude Code 2.1.217 (July 21, 2026), which stopped subagents from spawning nested subagents by default. It changed three days later. Claude Code 2.1.219 (July 24, 2026) raised the default nesting depth from 1 to 3, so subagents could spawn nested subagents up to depth 3.

The environment variable `CLAUDE_CODE_MAX_SUBAGENT_SPAWN_DEPTH` controls the depth. In 2.1.217 you set it to allow deeper nesting. With the 2.1.219 default of 3, setting it to 1 disables nesting:

```
CLAUDE_CODE_MAX_SUBAGENT_SPAWN_DEPTH=1
```